For MCP, OAuth and Git traffic, a self-hosted Claude Managed Agents server goes only where you permit. It contacts allowed MCP servers, allowed Git hosts for session repositories, and the OAuth authorization servers listed for workload authorization grants. Token endpoints carry a condition. Whether an endpoint was named by one of those authorization servers or refreshes an `mcp_oauth` vault credential, the server reaches it only when its host appears in `mcp.allowed_hostnames`.